When an application on the Claude API wants tool use parameters streamed with no buffering step, the feature to reach for is fine-grained tool streaming. It skips JSON validation as well as buffering, so the streamed parameters have not been validated as JSON. The feature first appeared as a beta on June 11, 2025, when it was enabled with the beta header `fine-grained-tool-streaming-2025-05-14`.